**Some callers of our MCP server have narrower scopes than others. I read that the tool list can't differ between connections, so must everyone see every tool?**

No, filtering by credentials is permitted. In Model Context Protocol (MCP) version 2026-07-28, the set of tools a server returns from `tools/list` MAY vary with the authorization presented on the request. Returning only the tools that the caller's granted scopes permit is a valid example. The reasoning is that credentials arrive as input on each request and are not state held by the connection. The rule you read still stands alongside this: the tool set MUST NOT vary per connection or as a side effect of other requests on it. Base your filtering on each request's authorization.